`egress.clusterCIDRs` in the `cma-sandboxes` Helm chart lists addresses added to the internet policy's `except` list, keeping Claude Managed Agents sandboxes on Kubernetes off them under `egress.mode: publicInternet`. Fill it before the first session runs with the cluster's API endpoint as a `/32` and any pod, service or node range outside the blocked private ranges. Sandbox nodes must not carry public addresses, so use a private cluster or private node pool; otherwise their range joins the list. `egress.clusterIsPrivate: true` replaces the list only when everything already sits inside the blocked ranges.

```yaml
egress:
  clusterCIDRs:
    - 203.0.113.10/32        # the cluster's API endpoint
```